**File entry in `resources`: which fields?**

Three, when you mount a file into a Claude Managed Agents session with the TypeScript SDK. `type` is the string `"file"`. `file_id` is the `id` returned by `client.beta.files.upload`. `mount_path` is the path at which the file is mounted, for example `"/data.csv"`.

```typescript
const session = await client.beta.sessions.create({
  agent: { type: "agent", id: agent.id, version: agent.version },
  environment_id: environment.id,
  async_tools: { type: "enabled" },
  resources: [{ type: "file", file_id: file.id, mount_path: "/data.csv" }],
});
```

In this call, `file` is the object that the upload returned. The entry refers to the uploaded file by ID, so the upload must finish before the session is created.